The marketing-claims-review skill in Anthropic's claude-for-legal product-legal plugin gives a "Ready to ship" verdict of Yes, With changes below, or No — rewrite needed. When the configured user role is Non-lawyer, the skill tells Claude not to issue "Ready to ship: Yes" without an explicit yes that an attorney has reviewed the copy, because approving a claim for publication is a legal act. If no attorney has reviewed it, Claude generates a one-page brief to bring to one. The other two verdicts are review calls, not approvals, and need no gate.